# Briefing: Sections 2 and 3 of the License Listed for FFmpeg 7.0.2

**Subject.** The third-party notices of the anthropics/skills repository (`THIRD_PARTY_NOTICES.md`) list FFmpeg 7.0.2 under the GNU General Public License v3.0. A "covered work" there is the unmodified Program or a work based on it, and "conveying" is propagation that enables other parties to make or receive copies.

**Duration and scope.** Section 2, Basic Permissions, grants its rights for the term of copyright on the Program. They are irrevocable provided the stated conditions are met. Permission to run the unmodified Program is unlimited, and fair use or equivalent rights under copyright law are acknowledged. Output from running a covered work falls under the license only if its content makes it a covered work.

**Works that are not conveyed.** A licensee may make, run and propagate these without conditions so long as the license otherwise remains in force. Sublicensing is not allowed; the license says section 10 makes it unnecessary.

**Outside help.** A licensee may convey covered works to others for the sole purpose of having them make modifications exclusively for the licensee or provide facilities for running the works. The licensee must comply with the license for all material whose copyright it does not control. Those others must act exclusively on the licensee's behalf, under its direction and control, on terms that prohibit copying the licensee's copyrighted material outside the relationship.

**Anti-circumvention law.** Section 3 says no covered work shall be deemed part of an effective technological measure under laws fulfilling article 11 of the WIPO copyright treaty adopted on 20 December 1996, or similar laws. Whoever conveys a covered work waives any legal power to forbid circumvention of technological measures, to the extent the circumvention is effected by exercising rights under the license.